**My research bot on the Claude Messages API used to fetch four pages per turn and now fetches one. A teammate says the model is the problem. Is it?**

Inspect the conversation history before blaming the model. When Claude isn't making parallel tool calls (several `tool_use` blocks in one assistant turn) as expected, the most common cause is incorrectly formatted tool results in the messages you send back. The typical mistake is appending each `tool_result` block as its own user message. A history shaped that way "teaches" Claude to avoid parallel calls.

Log the `messages` array from a recent request and find a turn with multiple `tool_use` blocks. All of their results should sit together in the single user message that follows. With async tools, an optional feature for slow custom tools, that grouping applies to each call's first `tool_result`.